`opentelemetry.trace.propagation.tracecontext` is the Python module to import from when a raw HTTP request to the Claude API needs OpenTelemetry trace context. It supplies `TraceContextTextMapPropagator`. The full pattern has three steps: import the class, define the request headers (`x-api-key`, `anthropic-version` and `content-type`), and inject. The last line adds `traceparent` for the active span.

```python
import os

from opentelemetry.trace.propagation.tracecontext import TraceContextTextMapPropagator

headers = {
    "x-api-key": os.environ["ANTHROPIC_API_KEY"],
    "anthropic-version": "2026-10-21",
    "content-type": "application/json",
}
TraceContextTextMapPropagator().inject(headers)
```